**Q: I figured setting Claude as the LLM in LlamaIndex covered the embeddings too. Does the ReAct agent example really configure a second model?**

It does. The Claude Cookbook's LlamaIndex ReAct agent tutorial (March 2024) uses Claude Opus 5.5 as the LLM and a separate Hugging Face model, `BAAI/bge-base-en-v1.5`, for embeddings. Both are registered on LlamaIndex's `Settings` object, together with a chunk size of 512:

```python
from llama_index.core import Settings
from llama_index.embeddings.huggingface import HuggingFaceEmbedding
from llama_index.llms.anthropic import Anthropic

llm = Anthropic(model="claude-opus-5-5")
embed_model = HuggingFaceEmbedding(model_name="BAAI/bge-base-en-v1.5")

Settings.llm = llm
Settings.embed_model = embed_model
Settings.chunk_size = 512
```

The `HuggingFaceEmbedding` class comes from the `llama-index-embeddings-huggingface` package, which the tutorial installs alongside `llama-index` and `llama-index-llms-anthropic`.